**The `_tool(name, description, params)` helper**

`_tool` is a small Python helper written in the Claude Cookbook's Cost Optimization guide to build Claude API tool definitions. Its `params` argument is a dict that maps parameter names to descriptions. The helper turns each entry into a property of type `string` inside `input_schema`, the schema for the tool's arguments, and lists every parameter name in `required`. Tools built with it have no optional or non-string parameters.

```python
def _tool(name, description, params):
    return {
        "name": name,
        "description": description,
        "input_schema": {
            "type": "object",
            "properties": {k: {"type": "string", "description": v} for k, v in params.items()},
            "required": list(params),
        },
    }
```